**What content type should a README.md get when I upload it to the Claude Files API? And is a .csv any different?**

Set the content type explicitly to `text/plain`. In the Python SDK it is the third item of the `file` tuple:

```python
uploaded = client.files.upload(
    file=("README.md", open("README.md", "rb"), "text/plain"),
)
```

Uploading is one of two ways to have the file read as text. The other skips the Files API: read the file and include its contents directly in the message.

A .csv file is already plain text, so both ways work for it too. The choice changes when you want the data analyzed or visualized instead of read. In that case, upload it for the code execution tool and reference it with a `container_upload` block.